**How long Sealed Safety Data stays in a Google Cloud bucket**

After 28 days, an object of Sealed Safety Data is deleted from the Google Cloud Storage bucket that you own for Enterprise Frontier Safeguards, a beta feature of Claude Platform. Permanent removal is a separate event that comes a day or more later. The timing is counted per object, based on that object's age. What carries out both the deletion and the final removal is the bucket's own set of lifecycle rules.